**Halfway through the self-hosted Claude Managed Agents upgrade guide: server chart done, sandbox chart next. GKE is on a 1.36 patch newer than 1.36.3-gke.1767000, and we haven't left `v1alpha1`. Run the guide's next `helm upgrade`?**

Skip that command. Upgrading the server chart first was correct. On GKE 1.36.3-gke.1767000 or later, though, the Agent Sandbox migration path for your GKE version takes the place of the upgrade guide's `helm upgrade` for the sandbox chart.

For your cluster, which is below 1.37.2-gke.1325000, GKE serves both `v1alpha1` and `v1beta1`, so the path is to hold automatic upgrades and move to `v1beta1` immediately. From 1.37.2-gke.1325000, GKE removes `v1alpha1`, and the path is to recover the cluster rather than start with the move.